Before every season, a community choir's Java admin tool should produce a programme document that singers can download. The developer plans to use a packaged skill with Claude for the job, and has set aside time to move the code to beta classes first.

That move is unnecessary. Agent Skills are non-beta in the Anthropic Java SDK, so the tool goes on calling `client.messages()` with the non-beta `MessageCreateParams`. Three types make up the request: `ContainerParams`, `SkillParams` and `CodeExecutionTool20260521`, the code execution tool class that goes with this feature.

The finished programme is fetched in a separate call to the files service, using the id of the output file:

```java
client.files().download(fileId)
```

Neither step uses `client.beta().messages()` or imports from `com.anthropic.models.beta.messages`.